The chat widget that Kenji is wiring up for a stationery store shows a raw list of objects where a sentence should be. He wants only the words meant for the shopper.

A Claude API response keeps its output in `response.content`, a list of blocks. The Claude Cookbook's Python customer service agent recipe (April 3, 2024) waits until its tool loop has ended, meaning `stop_reason` is no longer `"tool_use"`, and then pulls out the reply:

```python
final_response = next(
    (block.text for block in response.content if hasattr(block, "text")),
    None,
)
```

The expression takes the first block that has a `text` attribute. In the recipe's sample output, one such reply is "The email address for customer C1 (John Doe) is john@example.com." The second argument to `next` is the fallback, so `final_response` is `None` when the response has no text block, and Kenji's widget has to allow for that.